`plugin.json`, located at `.claude-plugin/plugin.json`, is the manifest of a Claude Cowork plugin. Its minimal required field is `name`, which must be kebab-case: lowercase with hyphens, no spaces or special characters. Anthropic's create-cowork-plugin skill gives this template:

```json
{
  "name": "plugin-name",
  "version": "0.1.0",
  "description": "Brief explanation of plugin purpose",
  "author": {
    "name": "Author Name"
  }
}
```

The version follows semver format (MAJOR.MINOR.PATCH) and starts at `0.1.0`. Optional fields are `homepage`, `repository`, `license` and `keywords`.